**Refresh tokens and agent sandboxes in Linked billing**

A refresh token is the OAuth credential that your back end sends to `auth.claude.com` to obtain a new pair of tokens for a customer. In Linked billing, part of the Claude Platform OAuth beta, it never goes into an agent's sandbox. When an agent works for one customer there, the sandbox receives that customer's access token and nothing more. Refreshing remains the back end's job, and after every refresh the back end delivers the new access token to the sandbox.